**Q: Left off `--base-dir` on `claude self-hosted-runner`. It exits before registering and complains about a directory. Why?**

A: With no `--base-dir`, the Claude Code self-hosted runner falls back to `/workspace` as its base directory, the place where it checks out repositories and creates per-session directories. That default works in only two cases: `/workspace` already exists and is writable, or you start the runner as root.

Whenever the runner can't create or write to its base directory, it quits at startup with an error that names the directory and never registers with the environment. Pass `--base-dir` with an absolute path that the runner can write to or create, and keep that directory dedicated to the runner. Self-hosted environments are in public beta on Team and Enterprise plans.